When a user asks to set up Mailopoly, or to connect, sign in or log in to it, the Mailopoly plugin for Claude has a component meant for that request. The component's description in the Claude marketplace begins, "Sign in to Mailopoly so its email tools work." This sign-in component is named `connect-mailopoly`.